**The `active` field and webhook refreshes**

`active` is the field, reported in `deliveryStatus`, that shows whether webhook delivery is suspended in the MCP Events Extension proposal (SEP-3415, 2026-10-05). `active: false` means the server suspended delivery because of repeated failures. A successful `events/subscribe` refresh on the existing subscription key sets `active` to `true`, because the refresh is the client's liveness signal. If delivery had been suspended, the server then resumes retrying the pending events.